A graduate student checking a forecast for her advisor wants to retrace the modeling work and see whether the result was tested with more than one random seed. The Clinical Trial Forecast skill in the anthropics/life-sciences repository requires a file for this. Its simulation brief, the prompt for the simulation-building agent, lists `run_log.txt` among the deliverables and assigns it three kinds of content. The first is what the agent ran, in order, with outputs. The second is the implementation choices, meaning the interpretations the agent chose where the parameter sheet `params.json` was ambiguous. The third is the two-seed reproducibility check. The student can read the log from the top to follow the sequence of runs, then find the two-seed check to answer her question.